**If the context report includes `over_limit`, can I read its `kind` to know whether my next request will be rejected?**

No. In the TypeScript Agent SDK's `SDKContextUsage` (the structured `/context` report), `over_limit.kind` records how Claude Code resolved the window, and it doesn't tell you whether the API accepts the next request. The object looks like this:

```typescript
over_limit?: {
  tokens_over: number;
  kind: "hard_limit" | "compaction_window";
};
```

You only get `over_limit` when `total_tokens`, the estimated tokens in use, exceeds `raw_max_tokens`, the window used for measuring. In that case `tokens_over` is the amount by which the session is over. Otherwise the property is absent, so check for it before reading it.